**Design note: three kinds of variable that managed `env` can't fully control in Claude Code**

Managed settings are the ones an organization deploys, and their `env` block sets environment variables for Claude Code sessions. Administrators should plan around three limits.

**Values that Claude Code or its host supplies.** Hosting environments own identity variables such as `CLAUDE_CODE_REMOTE` and `CLAUDE_CODE_ACCOUNT_UUID`, and no settings file can set them. Claude Code exports `CLAUDE_CODE_MESSAGING_SOCKET` and `CLAUDE_CODE_MESSAGING_TOKEN` itself. It ignores file values for the socket from v2.1.224 and for the token from v2.1.228.

**Values read only at launch.** The following come from the environment that Claude Code is started from, and every settings file's copy is ignored:

- `CLAUDE_CODE_DISABLE_DANGEROUS_RM_TIMEOUT`
- `CLAUDE_CODE_DISABLE_SUBSTITUTION_RM_PROMPT`
- `CLAUDE_CODE_DISABLE_INLINE_SHELL_RM_PROMPT`
- `CLAUDE_CODE_STRICT_INLINE_SHELL_RM_PROMPT`
- `CLAUDE_CODE_DISABLE_MOUNTED_DRIVE_RM_PROMPT`
- `CLAUDE_CODE_DISABLE_ULTRAREVIEW_TRUST_CHECK`
- `CLAUDE_CODE_DISABLE_UNCHECKED_ACTIONS_ERROR`
- `CLAUDE_CODE_DISABLE_POWERSHELL_CMD_RM_DENY`, a variable that requires v2.1.283 or later

**A switch that managed settings can only turn off.** `CLAUDE_CODE_EXPERIMENTAL_CODE_MODE` controls Code Mode. Managed, project, and local settings can't enable it; the shell, user settings, or a `--settings` file can.

| Where and what | Result |
| :- | :- |
| `0` in managed settings, the shell, user settings, or `--settings` | Code Mode stays off, whatever else is set |
| `1` in managed settings, `1` in the shell | The shell's `1` is ignored |
| `1` in managed settings, and the user wants Code Mode | The user sets a `1` in user settings |